Adding a cheaper model did almost nothing for the invoice at a wedding-planning app. The developer had given the inexpensive Claude model one small job, writing email subject lines, while the frontier model still read every vendor quote and drafted every timeline.

The saving in a multimodel strategy on Claude Platform comes from where the tokens go. Such a strategy pairs a lower-cost model with a frontier (highly capable) model, and it cuts spend because the lower rate applies to most of the tokens. Here, most tokens were still billed at the frontier rate.

The fix is to shift the volume. The lower-cost model should do the quote reading and timeline drafting, with the frontier model kept for a small share of the work. After the change, the developer tests with the app's actual prompts and data, comparing accuracy, response quality and handling of edge cases.